**Campaign performance analysis with Claude**

Marketing teams often run campaigns on several channels at once, and pulling that data into one unified view takes hours by hand. Claude does the consolidation and the analysis together. It processes multiple data sources, spots patterns across channels, identifies opportunities to reallocate spend, and delivers actionable recommendations.

Claude Academy presents this as the use case "Analyze campaign performance," a marketing task of about 10 minutes in Claude. The goal is to find the best and worst performing channels and to get specific budget reallocation recommendations for the next quarter.

In the Academy example, Claude analyzed Q3 data across three campaigns, three channels and three customer segments, and it returned two files. The first was an Excel performance dashboard with three parts:

- **Campaign Overview:** ROI, CPA and conversion rate by campaign, with conditional formatting that highlights the top and bottom performers.
- **Channel Analysis:** a performance breakdown by channel, with cross-channel attribution insights.
- **Budget Optimization Model:** reallocation recommendations and their projected impact.

The second file was a detailed Word analysis of 10-15 pages. It contained an executive summary, a part on what is working (top performers and success patterns), a part on what is not working (underperformers and root causes), and strategic recommendations in the form of a Q4 action plan. The analysis pointed to hidden opportunities such as an enterprise-email synergy, and its Q4 reallocation recommendations were projected to increase net profit by $185K.